A developer's travel-planning bot calls the Messages API, and he assumed long conversations would be shortened automatically. The histories keep growing, and no summary ever appears.

In the Messages API, threshold compaction is opt-in. This beta feature has the API summarize older context once input tokens reach a threshold, and it acts only on requests that ask for it. He asks by adding the `compact_20260112` strategy to `context_management.edits`. In Python:

```python
response = client.beta.messages.create(
    betas=["compact-2026-01-12"],
    model="claude-opus-5-6",
    max_tokens=16000,
    messages=messages,
    context_management={"edits": [{"type": "compact_20260112"}]},
)
```

This request sets no threshold of its own, so the default applies and compaction starts at 150,000 input tokens. A trip-planning chat shorter than that will still show no summary after he opts in.